Consider a content moderation job in which thousands of Claude requests repeat one long set of instructions and differ only in the post to be analyzed. The repeated instructions form a shared prompt prefix. When the job is submitted through the Message Batches API, prompt caching can cache that prefix to cut cost and latency. A cache hit is not guaranteed for any given request, because the batch may run requests at the same time and without a fixed order.